With HIPAA readiness enabled, a Claude Enterprise organization sees two effects on the Compliance API local session endpoints, which return sessions run on users' machines. Product scope shrinks to Cowork and Claude Code, so local sessions from other products such as Claude in Chrome are not returned. Storage is also short: captured session content is kept for 30 days.